**Q: If we remember a user's approval of an MCP skill and the server later changes a file, do we need to poll to catch it?**

Polling isn't required. SEP-2640, the MCP Skills Extension (created 2026-04-23, Final), says a persisted per-skill approval MUST be bound to the entry's `resources` set, meaning every `uri` and `digest` seen when the user approved. If a later entry from `skills/list` or `skills/get` shows a different set, because a file was rotated, added or removed, the host MUST treat the approval as revoked and prompt again before loading or executing. Without polling, both paths are still covered: changed content fails digest verification when read while the host acts on the skill, and a freshly fetched entry revokes the approval.